Building a dashboard for a newspaper's research desk, Chiara fetches all sessions in one call and looks for the metadata she expects on each. It is missing, and so are most of the attached resources.

In the beta Claude Managed Agents API for Amazon Bedrock, `GET /anthropic/v1/sessions` returns reduced objects of type `BetaManagedAgentsBedrockSessionListItem`. Of a session's resources, a list shows only the memory stores, each as its type tag and two IDs. Fields such as `metadata`, `stats`, the full `agent` and every resource in full are read by retrieving the session by its `id`:

```
GET /anthropic/v1/sessions/{session_id}
```

Chiara keeps the list call for her overview table and makes the per-session call whenever an editor opens a row for details.